A backdrop scene that stands still behind the Claude Code desktop window can have several causes under Anthropic's Theme examples plugin. The system may be asking for reduced motion, which holds each scene in a composed picture and deliberately hides fireworks bursts. The app may be drawing without GPU acceleration, in which case it halts the motion. The app's own Motion setting may also have this effect, but that varies by app version, and the mod itself does not read any app setting.